Amara builds a "recently changed" panel for a hospital supplier's operations team and sorts their AWS agents by creation date. An agent that was edited this morning stays at the bottom, still showing a date from months ago.

Agent list items in Claude Managed Agents on Amazon Bedrock (beta) carry two timestamps with different meanings, both in date-time format. An agent has numbered versions, starting at 1 and incrementing when an update changes it. `created_at` is when version 1 was created, and it is the same on every version. `updated_at` is when the version shown in the item was written.

The List Agents endpoint, `GET /anthropic/v1/agents`, shows each agent's current version, so `updated_at` there is the time that the current version was written. Amara sorts the panel's rows by `updated_at` in her own code and keeps `created_at` for a column showing the agent's age.